# Guidance and enforcement in Claude Code

CLAUDE.md is the instruction file that Claude Code loads at launch to tell Claude how to work. It is guidance, not enforced configuration. Each line in the file competes with all the other lines for Claude's attention. A file that grows by one rule after every problem ends up competing with itself, and Claude follows any single rule less reliably as the length increases. This is how the file works, not a bug in Claude. A leaner file gets a larger share of its rules followed.

Two consequences follow for anyone who maintains the file.

**Hard rules need a different mechanism.** Some instructions are soft conventions, and others are lines that must never be crossed. "Never push to main" is the second kind. Written in CLAUDE.md, it depends on Claude reading and respecting it, which happens most of the time. For an action that dangerous, most of the time falls short. The rule belongs in a pre-tool-use hook, which is code that runs before Claude takes an action and is able to block that action. If Claude attempts the push to main anyway, the hook stops it. A hook enforces a rule, while a line in CLAUDE.md only requests it, so CLAUDE.md should carry the softer conventions.

**The file needs the care given to production code.** A CLAUDE.md file is never finished and stays under revision. The aim is not to record everything that could be said about a project. Each line has to be justified, and a line that cannot be justified should be deleted so that the remaining rules face less competition.